**Q: I have a personal login and a business login at the same bank. Claude says the bank is already linked. What do I pick?**

Choose "Keep both." In Claude's Personal Finance, that option is meant for a second login at one bank, such as a joint or business account. Watch for overlap between the two logins. If the same account is visible under both, Claude counts it once as long as the bank shows it the same way under each login. When the bank presents it differently, the account may be counted twice in your totals, so compare important figures with your bank's app or statements. Personal Finance is in beta and limited to Pro, Max, and Ultra plans in the US.